**Architecture decision record: language for the nightly limits collector**

*Context.* We need a nightly job that reads Claude API limits through the Rate Limits API. We asked whether SDK support should decide the language.

*Findings.* Seven Anthropic SDK languages expose an organization resource and a workspace resource nested beneath workspaces. They differ in casing and call style.

Snake case:
- Python attributes: `client.organization.rate_limits`, `client.organization.workspaces.rate_limits`
- Rust methods: `client.organization().rate_limits()`, `client.organization().workspaces().rate_limits()`

Camel case:
- TypeScript: `client.organization.rateLimits`, `client.organization.workspaces.rateLimits`
- Java methods: `client.organization().rateLimits()`, `client.organization().workspaces().rateLimits()`
- PHP arrows: `$client->organization->rateLimits`, `$client->organization->workspaces->rateLimits`

Capitalized names:
- C# and Go: `client.Organization.RateLimits`, `client.Organization.Workspaces.RateLimits`

*Decision.* Every candidate language has both resources, so we chose Python, which the team already maintains. The prototype is Anthropic's quick start:

```python
client = anthropic.Anthropic()

rate_limits = client.organization.rate_limits.list()

# Automatically fetches more pages as needed.
for entry in rate_limits:
    models = f" ({', '.join(entry.models)})" if entry.models else ""
    print(f"{entry.group.type}{models}")
    for limit in entry.limits:
        print(f"  {limit.type}: {limit.value}")
```

It prints one heading per rate limit group, made of the group type plus any model names, followed by each limiter's type and value.

*Consequences.* The job's environment must set `ANTHROPIC_API_KEY` to an Admin API key, since the SDK's default client and the CLI both read it from there. The Python loop above retrieves extra pages without further code. Anyone porting the job should check the comments in that language's list example, which state whether it fetches more pages or reads only the first.